Adding the line `.claude/*.local.md` to `.gitignore` covers every rule file, since all of them sit in the `.claude/` directory and end in `.local.md`. The full name of each one takes the form `.claude/hookify.{descriptive-name}.local.md`, for example `.claude/hookify.dangerous-rm.local.md`. The location, the naming pattern and the gitignore step make up the file organization guidance in writing-hookify-rules, the rule-authoring skill of the hookify plugin in anthropics/claude-plugins-official.